A warning about low funds has followed Samir across every screen of the Claude for government organization admin portal for a week. He administers a school district's organization, has already read the message, and wants to know what makes it go away.

This is the spend-alert banner, which appears as the billing account's balance runs low and again when it runs out. The billing account is the funding pool that pays for the organization. The banner stays in place until Anthropic adds more credits to the account, which the tenant administrators arrange. A second route takes two steps: move everyone to Anthropic-managed seat tiers, and delete the organization's self-managed tiers. That clears the banner because an organization with only Anthropic-managed seat tiers gets neither the banner nor the alert email.